After asking Claude something like "What did we discuss about [topic]?", you may want to trace its answer to the conversation it came from, or remove that conversation altogether. Both are possible from the reply: when chat search, available on Pro, Max, Ultra, Team and Enterprise plans, brings in previous conversations, Claude shows links to the original chats and a way to delete particular ones. These links are called past chat citations.